A bare backdrop at the start of a new Claude Code desktop session, or right after `/clear`, is a known limit of Anthropic's Theme examples plugin, and the theme does not appear before a message is sent. Reopening an archived session likewise begins without a theme. Sessions running in another place, over SSH or in WSL for example, have no saved theme in common with those on the user's own machine.